**Confirming that a background task was stopped (TypeScript Agent SDK)**

Once a background task has been stopped, such as a `Monitor` watch cancelled early with its task ID, the TypeScript Agent SDK delivers a confirmation as the tool's result. It always contains `message`, `task_id` and `task_type`, and it may add `command`. The tool responsible is `TaskStop`, and the confirmation has the type `TaskStopOutput`.

```typescript
function logStop(output: { message: string; task_id: string; task_type: string }) {
  console.log(output.task_type, output.task_id, output.message);
}
```